**I've always assumed big ERP projects stall because of budget. Is that also the problem Tessera AI says it is solving?**

No, Tessera AI names a different cause. Its Claude Marketplace listing argues that most ERP (enterprise resource planning) and data transformations stall because no one fully understands the systems being changed. The exact wording is: "Most ERP and data transformations stall because no one fully understands the systems being changed." That diagnosis is Tessera's own argument, and it shapes how the product is pitched. Tessera AI, which is powered by Claude, says its AI agents first map the code, configuration and data across a company's estate before planning and executing the migration.